Priya, a data engineer, wrote a script that validates pipeline schemas and exits 1 whenever it finds problems. She wants Claude to explain those problems, yet her Claude Code skill dies precisely when the script has something to report.

The script runs as an injected command, the `` !`<command>` `` syntax whose output replaces the placeholder before Claude sees the skill. With the default `bash` shell, a non-zero exit counts as a failure and aborts the invocation. Only search and comparison commands get a pass for exit code 1, and a custom check script isn't one of them.

The fix under `bash` is to append `|| true` to any other command expected to exit non-zero:

```markdown
## Schema problems
!`${CLAUDE_SKILL_DIR}/check-schemas.sh || true`
```

The script's findings now land in the skill text, and its exit code of 1 no longer stops the skill from loading.